**Anthropic PHP SDK 0.5.0: client features**

Version 0.5.0 of the Anthropic PHP SDK (`anthropic-sdk-php`), released on 2026-01-30, added a `BaseResponse` class for accessing raw responses. It also brought idempotency header support. Setters were allowed to take either model class instances or arrays, and services were split into two types, normal and raw.